Anyone who wants to see Zoom's ready-made video chat components running can open a live demo in either of two variants. Visiting https://videosdk.dev/uitoolkit-no-sab/ loads the version without SharedArrayBuffer, whereas https://videosdk.dev/uitoolkit/ loads the version that has it. These are the demos of the Zoom Video SDK UI Toolkit listed by the Zoom plugin in Anthropic's knowledge-work-plugins repository.